Does a company need one agreement for itself and a second for its customers? For Enterprise Frontier Safeguards (EFS) on Claude Platform, it doesn't, because a single set of terms handles both. Other terms cards may appear at portal.anthropic.com, but they relate to different terms and don't stand in for the EFS acceptance. The place to accept is the card named **Enterprise Frontier Safeguards** in the Verification Portal.